The Terraform integration for Claude Platform is documented among the platform's SDKs. It can import resources that already exist on Claude Platform. Two details vary by resource: each kind of resource needs particular credentials, and each resource has its own behavior under Terraform. Installation and authentication are also covered in the Terraform documentation for Claude Platform.